Picture choosing the wrong AWS KMS key for a Claude Platform workspace and confirming the change. There's no way back, because the key can be neither detached nor swapped for another one. Deleting it in AWS makes things worse, since Anthropic can't recover the data under a deleted key. This is how attaching a customer-managed encryption key (CMEK) works, so check both the workspace and the key before you confirm.